An agent on a self-hosted Claude Managed Agents server might complete several MCP or web tool calls and then stop making progress with no error. That pattern fits an environment with nobody polling it: MCP and web tools don't need a worker, but the first call that does need one stalls the session. A successful session start proves nothing about worker availability, so make sure that every environment has a worker polling for work.